Thirty days of data retention is a condition for calling Claude Opus 5.6, unless the organization is eligible for zero data retention (ZDR) with that model. The Claude API enforces it by returning a 400 error to requests that fall short. Teams arriving from the Opus models 4.1 through 5.5, or from Claude Sonnet 5, 5.5 or 5.6, should check the requirement before switching, because those models aren't Covered Models and Claude Opus 5.6 is one.